**Deleting a Message Batch returned HTTP 400. How do I tell why?**

*My cleanup script calls the Claude API to delete finished batches, and I want proper error handling. Are there error codes specific to this call, and where in the response do they show up?*

Read `error.details.error_code` in the response body. For `DELETE /v1/messages/batches/{message_batch_id}`, two codes are listed:

- `claude_code_key_creator_not_member`, sent with HTTP status 400
- `organization_on_hold`, also sent with HTTP status 400

Since the two share a status, the number 400 alone won't distinguish them, and your script should branch on the `error_code` value. These aren't the only possible failures: like any Claude API method, this one can also return the general HTTP errors, so keep a fallback path for those.